A trainee coder keeps getting lost among diagnosis codes and wants to see how they are organized before hunting for a particular one. The ICD-10 MCP connector has three browsing tools, listed in the Healthcare MCP Tool Reference of Anthropic's Prior Authorization Review Skill (`anthropics/healthcare`).

`icd10_chapters` lists all 21 ICD-10-CM chapters with their code ranges and is described as a "Good orientation starting point." `icd10_category` browses codes by chapter, body system or condition type, for example "diabetes" or "circulatory". `icd10_hierarchy` navigates parent-child relationships in the code tree, which lets a user find more specific or broader codes.

The trainee can begin with the chapter list, browse the "diabetes" codes with `icd10_category`, and then use `icd10_hierarchy` to move from one code down to a narrower one or up to a broader one.